"How an Anthropic BDR in Japan runs his day with Claude Managed Agents" is an article that Anthropic published on October 16, 2026. BDR stands for business development representative, the job that its author, Shahboz Ibragimov, holds on Anthropic's Japan team. In the article he described how he clears his inbound queue and drafts bilingual customer emails using two products, Claude Managed Agents and Claude Tag.